**What does "still running at the compaction block" mean for async tools?**

*I thought every tool call had exactly one result, so how could one be unfinished when Claude's context gets summarized?*

Async tools in the Claude API don't follow the one-result pattern. A single async call may receive several `tool_result` blocks over time. Threshold compaction (beta), which summarizes older context into a `compaction` block when input tokens reach your trigger, can therefore happen while such a call is incomplete. To decide, find the most recent `tool_result` for that call that sits before the `compaction` block. If it has `status: "running"`, the call counts as running at that block. Earlier results for the call don't settle the question, because only the latest one before the block determines its state.